**`no setting in the server response could be applied as written` in Claude Code**

This cause appears in the startup notice, `/status` and `claude doctor` when Claude Code applied nothing from a server-managed settings payload and left its cache unchanged. Three conditions must all hold: every setting failed validation, none fell back to a stricter value, and the payload contains a key other than `cleanupPeriodDays` or `desktopSessionCleanupPeriodDays`. The failed-load entry also says which policy the session runs on. Clients that enforce fail-closed startup with `forceRemoteSettingsRefresh` exit at startup instead.